When a Model Context Protocol (MCP) server runs inside a private network, an organization on Claude Enterprise can still connect Claude to it. The feature that makes this connection is called MCP tunnels. Its release status on Claude Enterprise is general availability, as Anthropic stated when it announced the change.